"The incident number is right there in the report, several times," a support lead tells her engineering team. She had searched their document assistant for "INC-2023-Q4-011" and received sections that sounded relevant but said nothing about that incident.

This symptom is described in the Claude Academy course "Claude with Amazon Bedrock". In a RAG (retrieval-augmented generation) pipeline, semantic search matches by meaning. When a query contains a specific identifier such as "INC-2023-Q4-011", it may return sections that seem semantically similar but don't contain the needed information. That can happen even when the exact term appears multiple times in the relevant sections.

Her team's fix is to add lexical search, meaning classic text search for exact keyword matches, with the BM25 algorithm. BM25 gives rare terms such as an incident ID high importance. The team runs it alongside semantic search and merges the results.